**Q: Isn't the Microsoft 365 connector only for Team and Enterprise customers? I'm on Claude Pro and hoped to link both my personal account and my work account.**

It isn't limited to those plans. The Microsoft 365 connector is available on every Claude plan: Free, Pro, Max, Ultra, Team, and Enterprise. A personal Microsoft account can be connected on Free, Pro, Max, and Ultra, so Pro qualifies. The part of your plan that won't work is linking both accounts together, because Claude connects to one Microsoft account at a time. Choose the one that holds the data you need, and keep in mind that SharePoint and Teams are reachable only through a work or school account.